**Finding out why a local scheduled run was skipped**

A sleeping computer, an earlier run that hasn't finished, and other scheduled tasks already running can each cause Claude Code Desktop to skip a local task's run. To learn which of them applied to a particular run, open the task's detail page from **Scheduled** in the **Code** tab sidebar (**Routines** under the earlier name), find the skipped entry in the run history, and hover over it.